The management dashboard at a logistics company showed success on all the dispatchers' Macs, so Tomasz closed the ticket. A week later, dispatchers with standard accounts were still being asked for an administrator's password when Claude Desktop tried to update. He had pushed the Claude Desktop `.pkg` over the earlier installs in the company's third-party (3P) deployment.

One explanation is that the package was older than the app on those Macs. In that case macOS leaves the newer app unchanged and still reports that the install succeeded. A success report therefore doesn't prove that the `.pkg` replaced the app.

Before redeploying, Tomasz should confirm that the `.pkg` is version 7.37095.0 or later and at least as new as the installed app. He then deploys it through MDM (mobile device management), without repackaging it, while Claude Desktop isn't running.